`Files.copy(response.body(), Paths.get(path), StandardCopyOption.REPLACE_EXISTING)` saves a file downloaded from the Claude API to disk. Here `response` is the binary `HttpResponse` that the Anthropic Java SDK returns from `client.files().download(params)`, opened in try-with-resources, and `path` is the destination. `IO.println` comes from JDK 25; on earlier versions (the SDK supports Java 8 and later), use `System.out.println`.

```java
try (HttpResponse response = client.files().download(params)) {
    Files.copy(
        response.body(),
        Paths.get(path),
        StandardCopyOption.REPLACE_EXISTING
    );
} catch (Exception e) {
    IO.println("Something went wrong!");
    throw new RuntimeException(e);
}
```